**Before wiping a laptop**

A financial analyst's laptop is scheduled for a rebuild on Friday. She has months of conversations with Claude in Excel, several skills and a few connectors, and she has begun pasting chats into a Word file one at a time so that she keeps a record.

Her IT administrator has a command for this. The `claude-for-msft-365-install` plugin, which organizations use to deploy the Claude for M365 add-in on third-party platforms such as Amazon Bedrock or Microsoft Foundry, includes an export command that runs inside Claude:

```
/claude-for-msft-365-install:export-data
```

It copies four kinds of user data: chat history, skills, connector registrations and settings. The result is a read-only copy. The command is meant for the time before a device is rebuilt, so the administrator runs it ahead of Friday.